Create Federation Issuer, a beta Claude API endpoint, registers an OIDC issuer that Anthropic trusts for workload identity federation. This curl command registers GitHub Actions:

```bash
curl https://api.anthropic.com/v1/organizations/federation_issuers \
    -H 'Content-Type: application/json' \
    -H 'anthropic-version: 2026-10-21' \
    -H "Authorization: Bearer $ANTHROPIC_API_KEY" \
    -d '{
          "issuer_url": "https://token.actions.githubusercontent.com",
          "name": "github-actions"
        }'
```

The variable name `ANTHROPIC_API_KEY` is misleading here. Its value has to be an OAuth access token carrying the `org:admin` scope, obtained from `ant auth login --scope org:admin` or from a workload identity federation rule. The endpoint rejects Admin API keys.